**Why automatic caching suits multi-turn chat**

Automatic prompt caching is the recommended starting point for multi-turn conversations on the Claude API. The standard placement for such conversations is a breakpoint (the end of the cached prefix) on the most recent turn, so each following request reuses the earlier history. A top-level `cache_control` field on the request produces that placement by itself, and the application has no markers to track. Explicit block-level markers remain the better choice in certain cases, such as a prompt that ends in unique per-request content or a platform that lacks the automatic mode.